Fixing a typo or nudging a logo is quicker by hand than by describing it and waiting for a rewrite. A change to one slide or passage can be pinned there as a comment, and Claude makes it in that spot; in a doc, an @-mention of Claude brings a reply stating what changed and why. The user can also simply keep talking in the conversation. These are the three combinable ways to revise a Claude artifact. The first two belong to the paid-plan design, deck and doc experiences and are used on desktop or web.